**Walkthrough: from a RAR archive to a slide deck with the code execution tool**

A developer uploads an archive of survey results and asks `claude-opus-5-6`, through the Claude API with the code execution tool, for a five-slide summary. One possible sequence of tool calls follows.

**Unpacking.** The container includes command-line tools such as unzip, unrar, 7zip, fd, rg (ripgrep), bc and sqlite, so a `bash_code_execution` call can extract the RAR file and locate the spreadsheets. The extracted data must fit in 5 GiB of workspace storage.

**Writing the script.** A `text_editor_code_execution` call creates `build_deck.py`. The result is a `text_editor_code_execution_create_result`, and `is_file_update` is `false` because no such file existed. The script targets Python 3.11 on Linux x86_64 (AMD64) and works within 1 CPU and 5 GiB of RAM.

**Choosing libraries.** The script reads spreadsheets with openpyxl or xlrd and builds slides with python-pptx. Other formats are covered too: xlsxwriter, pyarrow, python-docx, pillow, pypdf, pdfplumber, pypdfium2, pdf2image, pdfkit, tabula-py, reportlab[pycairo] and Img2pdf are all pre-installed.

**Fixing a title.** Viewing the script returns a `text_editor_code_execution_view_result` with `file_type`, `content`, `num_lines`, `start_line` and `total_lines`. A `str_replace` edit then returns:

```json
{
  "type": "text_editor_code_execution_str_replace_result",
  "old_start": 12,
  "old_lines": 1,
  "new_start": 12,
  "new_lines": 1,
  "lines": ["-title = \"Draft\"", "+title = \"Survey results\""]
}
```

The `lines` field is in diff format.

**Delivering.** The final Bash command copies the deck into `$OUTPUT_DIR`, the directory captured when the command completes. The `content` list of that `bash_code_execution_result` then carries the deck's `file_id` for the Files API.